Prices, token limits and model IDs say nothing about how a model was evaluated for safety. A developer who still runs Claude Opus 4.8 and is writing up what is known about its safety testing needs the evaluations themselves. They are available at https://www.anthropic.com/claude-opus-4-8-system-card, in the document Anthropic calls the Claude Opus 4.8 system card.